**Loading a zipped plugin into Claude Code**

A plugin packaged as a `.zip` archive can reach Claude Code in two ways. The flag that previously took directories gained archive support in version 2.1.128 on May 4, 2026; that flag is `--plugin-dir`. For an archive hosted at a URL, version 2.1.129 added on May 6, 2026 a flag that fetches it for the current session, `--plugin-url <url>`.

```bash
claude --plugin-dir my-plugin.zip
```